A newly hired legal assistant has been given access to three cases in Filevine. A senior attorney mentions a fourth case with similar facts, and the assistant wonders whether asking about it through Claude would work even though that case doesn't open for him in Filevine.

It would not. In the LOIS connector for Claude, everything runs as the signed-in user. LOIS is Filevine's legal AI assistant, and its connector reaches only the matters and documents that the signed-in user can already access in Filevine.

For the assistant, the three matters he can open in Filevine are the ones he can ask about from Claude. The fourth stays out of reach through the connector as long as he cannot access it in Filevine itself. Using the connector also requires a Filevine account with the LOIS product.